`IBOAttendee::LeaveBo()` takes a participant with the Attendee role out of a breakout room in the Zoom Windows Meeting SDK. Because the host can disable returning to the main session, the breakout rooms example in the Zoom plugin for Claude calls `IsCanReturnMainSession()` beforehand and skips the leave call when that method returns false.

```cpp
if (!attendee->IsCanReturnMainSession()) {
    std::cerr << "[BO] Cannot return to main session (disabled by host)" << std::endl;
    return;
}

bool success = attendee->LeaveBo();
std::cout << "[BO] Leave room: " << (success ? "OK" : "FAILED") << std::endl;
```